**`@` mentions of sessions and `SendMessage` in Claude Code**

Typing `@` in the Claude Code prompt mentions another Claude session by its name, and Claude then uses the `SendMessage` tool to reach that session directly. This arrived in Claude Code 2.1.232 on August 13, 2026. The release also changed how `SendMessage` treats a bare name: when the name exactly matches one live session, the message is delivered without first asking to confirm with a ref.